**Lab: identify three captured request bodies**

Below are three `POST /v1/messages` bodies from a client that manages Claude message threads (beta) by hand. A message thread is a conversation stored briefly on the server. For each body, name its role and decide whether it needs the header `anthropic-beta: message-threads-2026-08-12`. Angle brackets mark placeholders.

```
A: {"model": "claude-opus-5-6", "max_tokens": 16000,
    "cache_control": {"type": "ephemeral"},
    "system": <prompt>, "messages": <whole conversation>,
    "thread": {"type": "create"}}

B: {"model": "claude-opus-5-6", "max_tokens": 16000,
    "cache_control": {"type": "ephemeral"},
    "messages": <new messages only>,
    "thread": {"type": "continue",
               "previous_message_id": "<previous response id>"}}

C: {"model": "claude-opus-5-6", "max_tokens": 16000,
    "cache_control": {"type": "ephemeral"},
    "system": <prompt>, "messages": <whole conversation>}
```

**A is a create request.** It needs the header. In the Python SDK the equivalent is `betas=["message-threads-2026-08-12"]` on `client.beta.messages.create`.

**B is a continue request.** The header is required again, since every threaded request carries both the beta and a `thread` field. It omits `system` and `tools`; including either, even as `null`, returns a 400. Python code sends this shape only under `if threaded and previous_id is not None`, meaning that threading is still on and an earlier response id is stored.

**C is the unthreaded fallback.** It has no `thread` field and goes out without the beta. A client switches to it after concluding that the conversation can't use a thread, for example on a `thread_unsupported_request` error. From then on, every turn of that conversation looks like C, with `system` and `history + new_messages` sent in full.

Now compare the first two lines of each body. They match on purpose. A continue request must repeat the fixed fields of the create request that started its thread, and this client simply sends the same `model`, `max_tokens` and top-level `cache_control` on all three.